**Questions and answers: read-only calls in a Claude Code mod**

In a mod's hook on `tool.check`, the event where Claude Code decides whether a tool call may run, `e.isReadOnly` carries the tool's own report about the call. It is available in Claude Code v2.1.304 or later.

*Which tools always report as read-only?*
Read, Grep, Glob, and WebSearch are examples of tools that report every call that way.

*What about Bash and MCP tools?*
A Bash call counts when its command passes the read-only command check built into Claude Code. An MCP tool call counts when the server sets that tool's `readOnlyHint` annotation to `true`.

*How do I run a hook for read-only calls only?*
Put the condition in the matcher, the filter object passed to `on`: `on('tool.check', { tool: 'Bash', isReadOnly: true }, hook)`.

*Can I write `isReadOnly: false` to catch the rest?*
No. With that matcher the hook never runs. Test `e.isReadOnly` inside the hook body instead.

*What does the body test look like?*
This JavaScript hook returns `ask` for each `mcp__github__` call that is neither read-only nor already denied:

```javascript
on('tool.check', { tool: /^mcp__github__/ }, async ($, e, next) => {
  const decided = await next(e)
  if (e.isReadOnly || decided.decision === 'deny') return decided
  return { decision: 'ask', reason: 'This tool can change the GitHub repository' }
})
```

Read-only calls and denied calls leave the hook with the decision Claude Code already made.

*Is read-only enough reason to return `allow`?*
It isn't, because the value is self-reported. WebFetch calls, for example, report as read-only while requesting a URL.